**When I'm planning what files go into a new skill, how am I supposed to figure out what to bundle?**

The skill-creator skill in Anthropic's financial-services repository, part of the financial-analysis vertical plugin, covers this in Step 2 of its creation process, planning the reusable contents. Take each concrete example of how the skill will be used and analyze it in two ways. First, consider how you would execute that example from scratch. Second, identify which scripts, references, and assets would help when that workflow is run repeatedly. Scripts are executable code, references are documentation loaded into context as needed, and assets are files used in the output. Doing this for every example gives you a list of the reusable resources to include in the skill.